A Python developer at a payroll-software startup keeps an internal coding assistant and needs two edits: a stricter instruction that must not overwrite a colleague's work, and a harmless label that can land at any time.

With Claude Managed Agents (beta), both go through `client.beta.agents.update()` in the Python SDK. The agent ID comes first, followed by the fields to change. Here `agent` is the agent object she last read:

```python
updated_agent = client.beta.agents.update(
    agent.id,
    version=agent.version,
    system="You are a helpful coding agent. Always write tests.",
)
print(f"New version: {updated_agent.version}")

client.beta.agents.update(
    agent.id,
    description="Writes and reviews code.",
)
```

The first call applies only if the agent is still at `agent.version`, returning a 409 error otherwise, and `updated_agent.version` reports the new version. The second call has no `version`, so it applies whatever version the agent is currently at.